`disableDeepLinkRegistration` is a setting of Claude Desktop on third-party (3P) that, when `true`, removes the entries that the app adds to the operating system. Those entries appear in places such as the macOS Dock menu and Spotlight, the Windows taskbar jump list, and folder menus, and they can include titles of Code sessions and tasks as well as folder paths. The setting also stops `claude://` links from opening the app. Sign-in to a plugin server outside **Code** needs those links.